Next quarter, a ferry operator's timetable Q&A service moves from App Service to Azure Kubernetes Service (AKS). Its developer is about to hand-write HTTP calls to local token endpoints so the service can authenticate to the Claude API, although the project already depends on the Azure Identity client library.

For a workload that already uses that library, the recommended route in Workload Identity Federation is to get the Microsoft Entra token from it, not from IMDS (the VM metadata service) or `IDENTITY_ENDPOINT` directly. Use `DefaultAzureCredential` with the scope `api://<APP_ID>/.default`, where `<APP_ID>` is the client ID of the app registration representing the Claude API audience.

Supply that token to the Anthropic SDK's identity token option, such as `IdentityTokenProvider` in C# or `identityTokenProvider` in TypeScript. The library selects the correct endpoint on every Azure platform, including AKS with Entra Workload Identity, so endpoint selection is handled both before and after the move.